# Code review: date validation in an MCP flight booking tool (TypeScript, zod)

**Under review:** a Model Context Protocol (MCP) server whose flight booking tool validates `departureDate` with this `zod` schema, the example used in MCP proposal SEP-1303 (created 2025-08-05):

```typescript
departureDate: z.string()
  .regex(/^\d{2}\/\d{2}\/\d{4}$/, "date must be in dd/mm/yyyy format")
  .superRefine((dateStr, ctx) => {
    const date = parseDateFr(dateStr);
    if (date.getTime() < Date.now()) {
      ctx.addIssue({
        code: z.ZodIssueCode.custom,
        message:
          "Dates must be in the future. Current date is " +
          formatDateFr(new Date()),
      });
    }
    return true;
  })
  .describe("Departure date in dd/mm/yyyy format");
```

The server currently answers a failed check with a JSON-RPC Protocol Error:

```typescript
error: {
  code: -32602,
  message: "Invalid params"
}
```

**Comment 1.** Only the regex can be described in the tool's input JSON schema. The `superRefine` step, which rejects past dates, is a programmatic check that JSON schema cannot express. A well-formed date like "12/12/2024" can pass the schema and still be refused here.

**Comment 2.** The custom message names the rule and today's date, but a Protocol Error hides it from the model. SEP-1303 spells out the result: the model never learns why the date was refused and makes the same mistake again, the task fails although a correction was within reach, and the user has to step in by hand.

**Requested change.** Report the failure as a Tool Execution Error, meaning a tool result with `isError: true`. SEP-1303's specification text assigns input validation errors to that mechanism, alongside API failures and business logic errors:

```typescript
"result": {
  "content": [
    {
      "type": "text",
      "text": "Dates must be in the future. Current date is 08/08/2025"
    }
  ],
  "isError": true
}
```

SEP-1303 is Final and kept as a historical record, so confirm against the current MCP specification before merging.